**How to send a first fast mode request with the Python SDK**

Fast mode makes a supported Claude model generate output faster, at premium pricing. These steps enable it in the Messages API.

**1. Pick a model that has fast mode on your platform.** Claude Fable 5.2 (`claude-fable-5-2`), Claude Mythos 5.2 (`claude-mythos-5-2`) and Claude Opus 5.5 (`claude-opus-5-5`) offer it. Claude Opus 5 (`claude-opus-5`) has it in research preview. Claude Opus 5.6 (`claude-opus-5-6`) has it on Claude Models on Google Cloud (Anthropic managed) and Claude Models on Google Cloud (Google managed).

**2. Check whether a beta header is needed.** The status of fast mode varies by model, and some models require the `fast-mode-2026-02-01` beta header on Messages API requests.

**3. Confirm your usage tier.** For Claude Fable 5.2, Claude Mythos 5.2 and Claude Opus 5.5, the Start, Build and Scale tiers come with a default fast mode rate limit, and there is no access request to file. An organization in the Evaluation tier gains fast mode for these models after it moves to one of those three tiers.

**4. Pass `speed="fast"` as a top-level argument.**

```python
client = anthropic.Anthropic()

response = client.messages.create(
    model="claude-opus-5-5",
    max_tokens=4096,
    speed="fast",
    messages=[
        {"role": "user", "content": "Refactor this module to use dependency injection"}
    ],
)

for block in response.content:
    if block.type == "text":
        print(block.text)
```

The loop walks `response.content` and prints only the blocks whose type is `"text"`. On Microsoft Foundry this pattern differs, because fast mode there uses separate `-fast` model IDs and no `speed` argument.